**Worked example: one session traced through the Zoom plugin's iOS design**

Consider an iOS app built on the Zoom Video SDK, with a Join button, a Leave button and a grid of participant tiles. This walk-through follows the architecture and design guidance in the video-sdk skill of the Zoom plugin, a partner-built Claude plugin in the GitHub repository anthropics/knowledge-work-plugins.

A user taps Join. The screen may be written in SwiftUI or in UIKit, and in either case it hands the action to the Session Store / Coordinator, the layer that sits between the interface and Zoom's SDK. Calling the Zoom Video SDK for iOS is the store's task.

For a token, the store turns to a Token API. That API forwards the request to a server-side signer of JWTs (JSON Web Tokens), so the path runs from the store to the Token API and from there to the server.

Suppose the user taps Leave while the join is still under way. The plugin says that join, start and leave actions should be explicit and serial. An app that follows this advice treats the leave as its own action and handles it in sequence, so that it does not run alongside the join.

The grid follows a separate rule. Tapping Join is no reason to draw a tile, because the guidance is to "Render participant tiles from delegate-driven state only." Delegate-driven state is state updated by the SDK's delegate callbacks, the calls by which the SDK reports to the app, and the grid changes when that state does.